"urgent", "High", "P1": a game studio's bug triage bot gets all three from Claude for the same kind of crash report, and the list of follow-ups is sometimes a single string. The prompt only asked for JSON.

A more exact prompt names each key and states its allowed values or its type, as this customer feedback prompt does:

```text
Analyze this feedback and output in JSON format with keys: "sentiment" (positive/negative/neutral), "key_issues" (list), and "action_items" (list of dicts with "team" and "task").
```

The parentheses give a closed set of values, a list, or a list of dicts with named keys. The studio can copy the pattern:

```text
Analyze this bug report and output in JSON format with keys: "severity" (high/medium/low), "symptoms" (list), and "action_items" (list of dicts with "team" and "task").
```

Where the JSON must follow a schema, structured outputs is preferred over prompting, unless more flexibility is needed than a schema allows.